**What's the worst a Can manage member could do to our attestation notes?**

*I'm about to give Can manage on the claude.ai Security posture page to three people. We've written long comments on our attestations. Surely each person can only edit what they saved themselves?*

Their reach is wider than that. **Can manage** lets a member replace and delete comments on the page, including comments that other members saved. It also lets the member clear attestations.

Clearing is the action to brief them on: it deletes the attestation's comment, whoever does the clearing, and the deletion cannot be undone. The same is true when an Owner clears one. For anyone among the three who only needs to read, **Can view** shows the same comments without allowing the member to attest or clear.